Amara runs a small recipe-testing business and has an agent that reads the cooking blogs her staff send it in chat. She never configured anything about links, and she wants to know which behavior is the default and what the alternative would be.

In the Claude Managed Agents beta API, `BetaManagedAgentsWebFetchURLSourceUserInput` states whether URLs in the text of user messages may be fetched. It is one of two objects. `BetaManagedAgentsWebFetchURLSourceAll` means every URL from that source may be fetched, and it is the default:

```json
{"type": "all"}
```

`BetaManagedAgentsWebFetchURLSourceNone` means the source contributes no URLs that may be fetched:

```json
{"type": "none"}
```

Because "all" is the default, Amara's staff links count as fetchable on this setting without any change. Switching to "none" would stop user messages from contributing URLs to the web_fetch tool.